**Path pattern of `launch-demos/`**

The `launch-demos/` directory of anthropics/claude-code-playground, a GitHub repository kept by the Anthropic DevRel team, is organised in two levels. The first level is the model and the second is the individual demo:

```
launch-demos/<model>/<demo-name>/
```

Here `<model>` and `<demo-name>` are placeholders for the name of a model and the name of one demo. The directory collects demos shown at model launches, along with their exact prompts and setups.